**Deciding whether an MCP server needs OAuth authorization**

Authorization in the Model Context Protocol (MCP) controls access to the sensitive resources and operations that a server exposes, so that only permitted users reach its endpoints. It is optional, and two questions settle whether and how to add it. This guide follows MCP version 2026-07-28.

*Which transport does the server use?* MCP's OAuth flow is meant for HTTP-based transports. A server on the stdio transport should take its credentials from the environment instead. Because a stdio server runs locally, it can also use credentials from libraries embedded in the server.

*What does the server do?* Authorization is strongly recommended if any of these is true:

- It handles user-specific data such as emails, documents or databases.
- You need an audit of who performed which actions.
- It grants access to its APIs that require user consent.
- It is built for an enterprise environment with strict access controls.
- You want rate limits or usage tracking per user.

If you adopt authorization, you are free to choose the identity system. MCP follows OAuth 2.1 and works with any authorization or identity system that meets the requirements of MCP authorization.

Your MCP server does not have to become a token issuer. It takes the role of an OAuth resource server, which validates access tokens and does not issue them. Authenticating the user and issuing tokens is the job of the authorization server, and the MCP client is an OAuth client that acts on the user's behalf. The remaining choice is about deployment: the authorization server can run as a separate service, or it can be hosted together with the MCP server.